**Why platform-specific Zoom SDK methods can go missing**

Missing required methods, or declaring methods that an interface does not contain, can both result from one absent project setting in a Zoom Windows SDK app. The SDK includes its platform-specific methods conditionally, behind the check `#if defined(WIN32)`. For that reason the Windows Meeting SDK build-errors guide, which belongs to the Zoom plugin in Anthropic's knowledge-work-plugins repository, tells developers to define the preprocessor symbol `WIN32` in their project settings.